A QA tester drags the corner of a Zoom meeting window to make it smaller while checking two apps from her team: a virtual classroom that arranges students across the whole meeting view, and a badge drawn over one person's camera. She wants to know which app is responsible for reacting.

The classroom app is. It uses Immersive Mode of the Zoom Apps SDK Layers API, which covers the entire meeting view. According to the Layers API reference in the Zoom plugin's zoom-apps-sdk skill (anthropics/knowledge-work-plugins), when the Zoom meeting window is resized, an immersive app must move and resize its participants and images.

The badge app uses Camera Mode, where window resizing is not relevant. Camera Mode draws against a fixed `renderTarget`, the dimensions to which its raw-pixel coordinates are relative, 1280×720 by default. Her resize test therefore belongs to the immersive classroom app.